A database-migration assistant works through a schema over many turns, and its message history includes Claude's thinking blocks. The developer wants to condense that history with a custom prompt. She worries that the summary will be written without the earlier reasoning, so she plans to paste that reasoning into the prompt.

That copy is unnecessary. In on-demand compaction on the Claude API (beta header `compact-2026-09-04`), she sends the conversation with `"compaction": {"type": "summarize"}` and gets back a summary block instead of a reply. The summarizer reads the entire conversation, including earlier thinking, whether or not she supplies an `instructions` string. Her `instructions` can stick to what the summary must retain, plus a line telling the model not to call tools.

The summarization call is also subject to the same safeguards as any other request. It can end with `stop_reason` `"refusal"`, in which case her code continues without a summary.